**`max_uses`, `citations`, `cache_control`: not part of the agent toolset**

`max_uses`, `citations`, and `cache_control` are unavailable on the agent toolset of Claude Managed Agents (beta). The SDK spellings include `maxUses` and `cacheControl` in Java and PHP, and `MaxUses`, `Citations`, and `CacheControl` in C# and Go. Remove all three when porting a `web_search` or `web_fetch` configuration from the Messages API server tools. The domain filter fields, `allowed_domains` and `blocked_domains`, keep their names, although Managed Agents applies stricter size and format rules to their contents.